An education company has two Anthropic organizations and one Google Cloud project behind its tutoring app. The developer asked to connect the project doesn't know which organization should own the connection, and he is tempted to use the one that he signs in to most.

The purpose decides which organization to use in the Verification Portal when linking a cloud account:

- **For a program:** link from the organization that has the program or is applying for it.
- **To send user profile IDs:** link from the organization that creates your user profiles.
- **For both, from two organizations:** ask the Anthropic account team which one to use.

In his case, one organization is applying for a program while the other creates the user profiles, and the project serves both goals. He asks the account team, since he couldn't move the project between organizations on his own afterward.